Priya administers cloud accounts for a logistics firm. While setting up her organization on the Claude API, she points a request at one of the firm's Google Cloud projects. The request comes back refused with HTTP status 409.

The error code she received is `gcp_project_controlled_by_another_organization`. According to the Claude API beta reference, it means that another organization has data controls turned on for this Google Cloud project, or turned them off recently. The conflict can therefore remain even after the other organization has switched the controls off. The error message says how long to wait, so Priya reads it before trying again.

The details object is `BetaGCPProjectControlledByAnotherOrganizationErrorDetails`, and it carries one field:

```
error_code: "gcp_project_controlled_by_another_organization"
```